Image Generator is a plugin made by MegaScenes and listed in the Claude plugin marketplace on claude.com. Its subject is shape illustration. According to the listing, the plugin assembles a modular pattern tile from four kinds of explicit input: shapes, repetitions, layout and palette. The assembled tile is saved in the user's MegaScenes library. The marketplace page offers the plugin through an "Add to Claude" button.